Before an AI system from a new vendor reaches production, its AI addendum should have been reviewed. If no such review exists for that vendor, Claude points the user to the vendor review command:

```
/ai-governance-legal:vendor-ai-review
```

Raising this flag is one of the handoffs made at the end of an AI impact assessment by the aia-generation skill, which belongs to the ai-governance-legal plugin in Anthropic's claude-for-legal repository.